`tools.agent_toolset_20260401.configs.write` is the config block for the `write` tool in `anthropic_beta_bedrock_agent`, the data source that the Anthropic Terraform provider offers for a Managed Agents agent on Amazon Bedrock. The block has two attributes, both read-only. One is `enabled`, a boolean. The other is `permission_policy`, the permission policy for tool execution.

```text
tools.agent_toolset_20260401.configs.write
  enabled            (Boolean)
  permission_policy  (Attributes)
```